A research pharmacist reviewing a draft notices that it says only "take as directed" and needs to tell the investigator what is missing. Section 6.1.2, Dosing and Administration, of the FDA Clinical Protocol Template in Anthropic's anthropics/healthcare clinical-trial-protocol skill asks for the procedures used to select each participant's dose, for both the study intervention and the control product. For drugs, the description covers four things. Timing of dosing means, for example, time of day and interval. Duration means, for example, how long participants will be given the intervention. The planned route could be oral, nasal or intramuscular. The last item is the relation of dosing to meals. She returns the draft with those four gaps marked, for the placebo as well as the active drug.